New equity has to show up consistently in two places. Any movement in balance sheet Common Stock/APIC (additional paid-in capital) should equal the Equity Issuance recorded in cash from financing, so their difference, the Equity Raise Tie-Out, must be 0. Likewise, Equity Raised in Year 0 minus Beginning Equity in Year 1 must be 0, which is the Year 0 Equity Tie-Out. These checks come from the formula reference of the 3-statement-model skill in the model-builder plugin of Anthropic's anthropics/financial-services repository.